**The retrieve-session endpoint as a lookup step for staging**

`GET /v1/sessions/{session_id}` returns a session, including its `metadata` field, in Claude Managed Agents (beta). For a self-hosted sandbox, the spawn script or `--on-work` handler uses it as a lookup. The script takes the session ID from the work item it was given, places that ID in the path, and reads `metadata` (`Metadata` in C# and Go) from the response. The values found there, such as an S3 path, tell the script what to stage.